**Maintainer notes: a portable chart-reading library built on Claude**

Our open-source library sends chart images to Claude through the Messages API and returns a description of what they show. Users run it on different platforms, so contributors should know these design choices.

**The supported platform list has seven entries.** Messages API vision works with all Claude models on the Claude API, Claude Platform on AWS, Claude Models on Google Cloud (Anthropic managed), Amazon Bedrock, Amazon Bedrock (bedrock-runtime), Claude Models on Google Cloud (Google managed) and Microsoft Foundry. The library therefore needs no list of image-capable models.

**Base64 is the default source type.** An `image` content block can carry base64 data embedded in the request, a URL to an image hosted online, or a `file_id` returned by the Files API. Three platforms accept only base64: Amazon Bedrock, Amazon Bedrock (bedrock-runtime) and Claude Models on Google Cloud (Google managed). Defaulting to base64 gives one code path that avoids this restriction. The library refuses URL and `file_id` options when the user has configured any of those three.

**Grouping of charts is configurable.** The same three platforms have lower request size limits, so the number of charts packed into a request is a setting and never a constant.

**Prompt changes start from the cookbook.** Interpreting charts is one of the tasks that Claude's vision is used for, and extracting content from forms is another. The multimodal recipe at https://platform.claude.com/cookbook/multimodal-getting-started-with-vision offers tips and best-practice techniques for such work. Contributors who adjust prompts, or who pick up the requested form-extraction mode, should read it first.